The mock sign-in provider in the self-hosted Claude Managed Agents release supplies single sign-on so you can try the server's console on the Docker Compose stack. It hands an administrator's token to anyone who reaches it. On Docker Desktop, the sandbox containers are among those that can reach it. Under some Docker Engine releases before 28.3.3, machines on your network can too. Use the provider with throwaway data only.